**What counts as a correct letter, quote or pre-screen**

Fifty cents is the tolerance on a quote's amount in the latency cookbook's auto-claims eval, and the quote must also reach the right verdict. For a pre-screen, the list of prior claims has to be exactly those that count, and the score has to be right. Three conditions apply to a letter: the correct template is chosen, the "Pay After Acceptance" entry is right for the loss state, and the approved wording of that template appears with the decision's figures filled in. These are the grading rules of `desk_agent` in the Claude Cookbooks.